**What to send back after a turn that consulted an advisor**

When a Claude API conversation continues past a turn in which the model asked an advisor model for advice, the history for the following request needs everything that the response contained. Copying only the text into `messages` drops part of it. The correct step is to append `response.content` in full. That includes any blocks of type `advisor_tool_result`, which are produced by the server-side advisor tool, a beta feature enabled with `advisor-tool-2026-03-01`.